**An MCP server called `workspace` won't load in Claude Code**

If you define an MCP server named `workspace`, Claude Code skips it and reports:

```text
"workspace" is a reserved MCP server name and was not loaded
```

Changing the name in the server's definition solves the problem, for example by calling it `my-workspace`. The name collided with one of Claude Code's reserved MCP server names, a set that includes the names of its built-in servers.